# Glossary: names you meet when resuming turns with the Claude SDK

These entries cover Resumable Messages, a beta feature of the Claude API (header `resumption-2026-10-08`) that lets a turn pause and continue with a resumption token.

**`resumption`.** The request parameter that enables the feature and carries the token. In the Claude SDK, the beta Messages methods accept it.

**Automatic resuming.** An SDK mode in which the tool runner and the thread helper resume a paused turn so that your code doesn't have to.

**Tool runner.** An SDK helper for tool use. If automatic resuming is off, it goes no further than `max_tokens` or the server timeout.

**Thread helper.** The SDK helper for message threads. It attaches the token for you, so resuming on it means creating a new tool runner on the thread or sending a request with no messages.

**`incomplete_content`.** The place where an unfinished block appears. Under automatic resuming, you receive the turn as it is once it reaches your limit or has no token. Any incomplete block is found here, and `content` can be empty.

**`pause_turn`.** A stop that occurs with server tools, the tools whose calls the API runs. The response has `stop_details.resumption` and holds no incomplete block. Resuming it with its token makes the API run every server tool call that lacks a result, with skipped calls excluded.

**`stop_details.resumption`.** The field to read on a `pause_turn` response before resuming. A response can lack a token, and Resumable Messages has separate guidance for that case.